Three questions for the attorney close a one-page summary that also names the counterparty, says whether the NDA is mutual or one-way, lists the playbook checks performed, notes any gaps in the playbook and describes the risks of signing without changes. Claude produces it for a user whose Role is Non-lawyer, when an NDA has been triaged GREEN but no attorney has yet looked at it. The instruction comes from nda-review, the NDA triage skill in the commercial-legal plugin of Anthropic's claude-for-legal repository.